A Python newsletter tool has a handler for the monthly spend cap on Messages API calls, but it never runs. The general rate-limit handler above it takes every 429.

In the Python, TypeScript and C# Claude SDKs, an error class catches its subclasses too. `RateLimitError` therefore also catches `EnforcedSpendLimitReachedError`. Putting the narrower class first fixes the tool:

```python
try:
    ...  # Messages API call
except anthropic.EnforcedSpendLimitReachedError:
    ...  # spend cap reached
except anthropic.RateLimitError:
    ...  # any other 429
```

An error code is the value in `error.details.error_code` that names one specific cause, and each code has a class of its own. For the spend cap, these are `anthropic.EnforcedSpendLimitReachedError` in Python, `Anthropic.EnforcedSpendLimitReachedError` in TypeScript, and `Anthropic.Models.AnthropicEnforcedSpendLimitReachedException` in C#. The ordering rule matters in C# as well, where `AnthropicRateLimitException` also catches `AnthropicEnforcedSpendLimitReachedException`.